Three siblings run a small web shop and share the technical chores. Each has a different computer and a separate Claude subscription, and they want to know which of them can have a cloud coding session run commands on their own machine.

Two things decide it: the plan and the operating system. Local tool calls, meaning a Claude Code cloud session working with files and running commands on the user's computer, are in research preview on Pro, Max, and Ultra plans, on macOS and Linux. Anthropic stated this in its Claude changelog on November 30, 2026. The sister with a MacBook and a Max plan meets both conditions, and so does the brother running Linux on Pro. The third sibling has to check both lists too, since those three plans and two operating systems are the ones Anthropic names.